**How much to plan depends on which number changes**

Planning effort for a self-hosted Claude Managed Agents upgrade follows from whether the database schema changes. Going to 0.20.0 from an earlier release alters the schema irreversibly and takes the server offline while releases are switched, which calls for a maintenance window. If the first two numbers of the version stay the same, no migration runs, and the operator can omit both the backup and the "From" lists of per-release changes. Leaving servers up is an extra allowance for Kubernetes deployments. An update of that lighter kind is called a patch release.